**The group member record**

A group member record, returned by List Compliance Group Members in the Claude Compliance API, includes `user_id`, `email`, `created_at` and `updated_at`. It identifies one person in a group. For that person's full name, look them up through the organization users list.

```json
{
  "user_id": "user_01WxYzAbCdEfGhJkMnPqRsTu",
  "email": "priya@example.com",
  "created_at": "2025-06-01T10:00:00Z",
  "updated_at": "2025-06-15T14:30:00Z"
}
```